**Is phone number lookup in the Sent connector free? And what does it tell me?**

It is not free, because each lookup is paid. The tool is `numbers.lookup`, part of the Sent connector that lets Claude send and manage messages on SMS, WhatsApp and RCS. A lookup checks six things about a phone number: its validity, its carrier, its line type, its country, its VoIP status and its porting details. Since the charge applies per lookup, asking Claude to check a list of numbers means paying for every number looked up.